**`release_notes` is null on a version that appeared after my failed upload**

So, long story: my upload to the Claude Platform Plugins API returned a 502, several jobs share our key, and now there's a new version with `release_notes` set to `null`. The timing looks right. Can I claim it as mine and move on?

**Answer:** Treat it as not yours. That rule covers a `null` in `release_notes`, and it covers any other case where you cannot tell whether a plugin or version came from your upload.

For a failed Create a version request, finding no version of yours means that you send the upload again. The cost is a possible duplicate: if your first attempt was stored, the plugin has two identical versions. Setting a distinct `release_notes` value on each build makes later checks answerable.